# Training scenario: a screen-share with a new EFS administrator

Tomás has just started administering Enterprise Frontier Safeguards (EFS) for a platform that offers it to customers. He shares his Claude Console screen with Hana, who coaches him through four gaps.

**Two controls are absent.** Tomás sees neither **EFS eligible** nor **Encryption keys**. Hana has him check for the Organization Admin role, since both fixes start there. For **EFS eligible**, the organization must also have accepted the EFS terms, which the eligibility list download needs too. With role and terms confirmed, a control that's still missing becomes a question for the Anthropic account team.

**Encryption keys stays hidden.** On the **Data retention** page, **Organization** wasn't selected. Hana adds that if the control were missing a day after they got access to EFS, they would ask the account team or contact Anthropic support. Had **Configure** been missing on the **Programs** page, access to EFS would be the thing to check.

**A checkbox isn't there.** Tomás looks for **Use this workspace exclusively for one of your customers**. No user profile exists yet, and the checkbox needs at least one. His Console also lacks **Add user profile**, so they create the profile with the API. The account team is the next stop if the checkbox doesn't appear afterward.

**Changes are refused.** Turning on EFS fails because Tomás chose the Default Workspace, where turning off Anthropic Human Review is refused as well. He switches workspaces. Hana warns that both changes are also refused while the Compliance API is off, and that a bucket or key can't be attached while Human Review is on. One Admin API request that sets both storage fields attaches the bucket and turns off Human Review.